**Java question. I usually construct requests with builders. Does Anthropic's SDK have them for Claude Managed Agents, and what are they called?**

It does. The Anthropic Java SDK includes classes and builders for Managed Agents, which it supports in beta, and their names follow the pattern `BetaManagedAgents*`. Type that prefix in your IDE or search for it in the code to find them.

To reach agents, chain two method calls on the client. Each step has parentheses, because `beta()` and `agents()` are methods in Java:

```java
client.beta().agents()
```

The `anthropic-sdk-java` repository at `https://github.com/anthropics/anthropic-sdk-java` holds the exact class names, builders and method signatures, so check there when you need a specific one.